**Claude for Desktop as a test host for MCP servers**

Claude for Desktop is the host application that the Model Context Protocol (MCP) server-building tutorial uses to test a newly built server, such as the C# weather server. The app has to be installed first, and the latest version can be downloaded from https://claude.ai/download. Anyone who already has Claude for Desktop should make sure it is updated to the latest version before configuring a server in it.